"Something looks off in here" is the kind of review comment that frustrates Hana, a junior engineer at a logistics firm. Before she tries an automated reviewer, she wants to know whether it will point to the exact place and say what to change.

According to its listing in the Claude marketplace, the Optibot Code Review plugin for Claude Code delivers line-specific feedback with file paths and actionable fix suggestions. That tells Hana which file and line a comment concerns, and gives her a proposed fix to consider.

Each Optibot review produces a summary of the changes and file-level inline comments, meaning remarks attached to the files under review. A review also tracks her daily usage quota. To get this output on work she has not yet committed, Hana can ask Claude to "review my changes with optibot".